**Q: I'm new to the Claude Agent SDK. Resuming needs a session ID, but I never chose one. Where do I get it?**

The result message carries it. While you loop over the messages that `query()` yields, check for the result and save its `session_id` field. TypeScript identifies that message by `message.type`, and Python identifies it by the `ResultMessage` class:

```typescript
let sessionId: string | undefined;
// inside the for await loop over query():
if (message.type === "result") {
  sessionId = message.session_id;
}
```

```python
session_id = None
# inside the async for loop over query():
if isinstance(message, ResultMessage):
    session_id = message.session_id
```

The field is spelled `session_id` in both languages. Give the saved value to the `resume` option of a later query. A connection or process failure yields no result message, so in that case the loop captures no ID.